Three marks tell a user of the Commercial Counsel plugin where each integration stands after setup:

```
- ✓ [Integration] — connected (tested)
- ⚪ [Integration] — configured but not verified. Open your MCP settings to confirm.
- ✗ [Integration] — not found. [Feature] will fall back to [manual alternative]. [How to connect.]
```

The middle mark is for connections Claude cannot probe, and a one-line how-to accompanies it. Someone who sets up a missing connector later can run `/commercial-legal:cold-start-interview --check-integrations` to have availability checked again. This reporting format is defined by the `cold-start-interview` skill of `commercial-legal`, which Anthropic publishes in the GitHub repository anthropics/claude-for-legal.